**Q: I'm planning a backfill that reads lots of flagged messages on Claude Platform on AWS. Can I fire them off as fast as I like?**

Pace them. In the Safety Cases API, message reads (requests to read a flagged message) have a rate limit on Claude Platform on AWS and on Claude Models on Google Cloud (Anthropic managed), and your job should stay within it.

If any Safety Cases API request comes back with a 429 or a 503, retry it later. One exception to plain retrying is a message read that keeps returning 503. For that one, check the workspace's customer-managed key if it has one, and investigate the message another way if you still can't read it.